A podcast-hosting platform calls the Claude API from Go with hand-built HTTP requests to draft episode descriptions. The team never adopted the Anthropic SDK, and they wonder whether the API's timing records can still be tied to the traces their service produces.

They can. For raw HTTP or another client, the application injects the active span's trace context into the request headers itself. A span is OpenTelemetry's timed record of one operation, and its trace context identifies the trace that API spans should join. One line does the injection before the request is sent:

```go
ctx, span := otel.Tracer("my-service").Start(ctx, "draft_description")
defer span.End()

propagation.TraceContext{}.Inject(ctx, propagation.HeaderCarrier(req.Header))
```

`req` is the outgoing request to the Claude API, and `ctx` must carry the active span. The `propagation` package is imported from `go.opentelemetry.io/otel/propagation`, and `otel` from `go.opentelemetry.io/otel`.